**I've been hunting for the Save button in my Claude deck for five minutes. Where is it, and how am I supposed to make edits anyway?**

There isn't one. Claude Slides saves changes as you make them, so the deck has no Save button. As for making those changes, you have three options. You can edit the deck by hand, working directly on the slides. You can leave a comment for Claude on something you want changed. Or you can ask in the conversation that sits beside the deck. All three are available for the same deck, and whichever you use, the result is kept without any extra step.